A data engineer at a health system is writing a list of variables to extract and has not set allowed limits for any of the numeric ones. She wants to know whether a typo, such as an extra digit in a lab result, will pass unnoticed or be thrown away. The clinical-note-extract skill in Anthropic's anthropics/healthcare GitHub repository supplies default numeric plausibility ranges, used when the schema omits `range`. These are sanity bounds, not normal ranges, so an abnormal but believable reading still falls inside them. According to the skill, a value outside the bounds is almost certainly a unit or transcription error and "should be flagged, not dropped." The defaults cover measures such as heart rate, blood pressure, HbA1c and weight, so a suspicious number there stays in the record with a flag.